Group-based rules on the Claude apps gateway seem to ignore everyone at the hospital-software vendor where Leila runs identity. She decodes an id_token, the identity token issued at sign-in, and sees that the memberships are there, but under a different name and several levels deep.

By default the gateway reads membership from the claim called `groups`. The `groups_claim` field in the `oidc` block of `gateway.yaml` points it at another claim. It accepts a flat key, which suits Microsoft Entra, where app roles are emitted under `roles`:

```yaml
oidc:
  groups_claim: roles
```

For a nested claim like Leila's, the field also accepts an RFC 6901 JSON Pointer, a slash-separated path into the token:

```yaml
oidc:
  groups_claim: /resource_access/gateway/roles
```